**The `com.anthropic.sdk.csharp*` trace source**

`com.anthropic.sdk.csharp*` is the source to add to an OpenTelemetry tracer provider in order to get the spans produced by the Anthropic C# SDK:

```
com.anthropic.sdk.csharp*
```

The trailing asterisk is part of the value. Native support for OpenTelemetry tracing was added to Anthropic.Vertex, the SDK's package for Claude on Vertex AI, in version 0.6.0, released on 2026-10-14.